**Q: We're switching a customer from EFS to zero data retention. My plan is to clear "EFS eligible" on their profile and then set up ZDR separately. Sound right?**

Don't clear it. On Claude Platform, the eligibility mark on a customer's user profile, shown as **EFS eligible** in the Claude Console, is shared. One mark covers both Enterprise Frontier Safeguards (EFS) and zero data retention (ZDR).

For a customer whom your platform will serve with ZDR, keep the mark as it is. The only action needed to end EFS for them is moving their traffic off EFS. Removing the mark is the step for customers who won't be served with ZDR.